Giving Claude a browser through the Anthropic SDK's beta browser toolset takes one list entry. Create the driver, the object that operates the browser, and hand that very instance to the tool runner that runs the agentic loop. It goes in `tools`. Below, `client` is a TypeScript `Anthropic` client and `browser` is the driver:

```typescript
const runner = client.beta.messages.toolRunner({
  model: "claude-opus-5-6",
  max_tokens: 1024,
  tools: [browser],
  messages: [{ role: "user", content: "Open example.com and tell me its heading." }]
});
```

Python writes the same entry as `tools=[browser]`.